A coding agent assigned to add Claude to a bakery's C# pre-order system has stalled. Unsure of one property name, it wrote a small reflection program to print every member of a class and launched it with `dotnet run`. The first compile was slow enough to be moved to the background, and the agent is now polling for it.

With the Claude API C# SDK there is a quicker route. Candidate names come from the installed DLL:

```bash
strings ~/.nuget/packages/anthropic/*/lib/*/Anthropic.dll | grep -i <term>
```

The next step is to write the real `Program.cs` with those names and compile it. If a member name is wrong, the compiler points at it within a few seconds:

```
error CS1061: 'X' does not contain a definition for 'Y'
```

That is faster than any reflection probe, so escalating to one is the step to avoid.